**Q: I just enabled a skill in my Claude settings while a Claude Code session was open. How long until it shows up? And could Claude Code mess with what's in my account?**

Claude Code syncs skills from your Claude account when a session starts, then checks for changes about every 10 minutes. An open session should therefore pick up the skill at its next check.

Your account is safe from edits because the sync is one-way: it reads from your Claude account and never changes anything in it. Syncing requires Claude Code v2.1.273 or later, signed in with the same Claude account, and it doesn't happen with an API key or on a cloud provider such as Amazon Bedrock.